Getting a cited answer from tool-retrieved documents takes a second Claude Messages API call, with two messages added first. The assistant turn is echoed back, followed by a user message holding the results. Because the `tool_use` block, which is Claude's request to run the tool, can appear at any position in `response.content`, it is located by type. In the Anthropic Python SDK, the list of citation-enabled `search_result` blocks (`results` below) becomes the `content` of a `ToolResultBlockParam`:

```python
tool_use = next((block for block in response.content if block.type == "tool_use"), None)
if tool_use is not None:
    messages.append({"role": "assistant", "content": response.content})
    messages.append({
        "role": "user",
        "content": [ToolResultBlockParam(
            type="tool_result", tool_use_id=tool_use.id, content=results
        )],
    })
    final_response = client.messages.create(model="claude-opus-5", max_tokens=1024, messages=messages)
```